**Confirmation exemptions for user plugins on 3P**

The plugin confirmation in Claude Desktop on third-party (3P) has version-specific exemptions. In 20.10192.0 or later, it is skipped for a user's plugin that starts nothing on the device by itself, such as one holding only remote MCP servers and skills that don't pre-approve tools with `allowed-tools`. If Claude Desktop can't tell what the plugin starts, for example because it can't read the files first, it asks. In version 20.3155, the exemption covers an uploaded plugin that holds only text and nothing that can run code or give Claude a tool.